**Q: I've just been asked to set up a group to oversee AI at our life sciences company and I've never done this. Who should sit on it?**

Anthropic's Enterprise AI Transformation Guide for Life Sciences calls this group an AI steering committee, and it says successful change management starts there. The committee should represent critical functions and hold real decision-making authority. The guide recommends five kinds of members:

- A C-suite sponsor can clear organizational obstacles.
- Functional leaders understand operational realities.
- Technology executives grasp implementation requirements.
- Finance representatives track return on investment (ROI) and budgets.
- Legal or compliance leaders can set governance.

When recruiting, check both conditions: that each function has a seat, and that the committee can actually make decisions.